**Q: Beyond the provider, project and workspace keys, what extra configuration keys does each sign-in method need in Claude Desktop on 3P for Claude Models on Google Cloud (Anthropic managed)?**

Each method has its own:

- In-app Google sign-in needs `inferenceVertexOAuthClientId` and `inferenceVertexOAuthClientSecret`, holding your OAuth client's ID and secret.
- A credentials file needs `inferenceVertexCredentialsFile`, set to the file's absolute path.
- A helper script needs `inferenceCredentialHelper`, set to the script's absolute path.

gcloud sign-in adds none of these. Remember also `inferenceCredentialKind`, which every method needs, and `inferenceModels`, which in-app sign-in, gcloud sign-in and credentials files all require.